**Do I index Claude's context snippet instead of the chunk?**

*With contextual retrieval, I figured Claude's snippet replaces the original chunk, and that it only needs to go in my vector store. Correct?*

Neither part is right. The snippet that Claude writes is an addition to the chunk, not a substitute for it. You combine the generated context with the original chunk text, and the merged result is called a "contextualized chunk". For example, Claude's snippet and an input chunk headed "Section 1: Software Engineering" merge into one piece of text holding both. That contextualized chunk is what you store, and it goes into both of your indexes: the vector index and the BM25 index. Both then hold the chunk's own words along with the description of where it fits in the document.